"Get the account owner to try it, she has more permissions," suggests a teammate at a construction-bidding platform after a save is rejected. Another proposes refreshing a few times.

Neither helps when the Security posture page in claude.ai says an attestation has a comment that the page no longer shows for the organization. A reload does not end this refusal, and it can apply to every member who can attest (save a value on a control), an Owner included.

Retrying also carries a risk beyond wasted time. In some cases the page does not refuse the save, and saving the attestation again can then delete the comment without showing it first. An attempt that appears to succeed may be the one that removes the text. The team should leave the attestation alone, ask no other member to try, and contact the Anthropic account team.